Rapid and secure deployment of the newest models was the benefit that Andrew Crowder credited to the way his company accessed Anthropic models. The route he named was Amazon Bedrock, where Claude is available. Crowder made the claim as VP of Engineering at Carta Healthcare, a healthcare company that handles protected health information and runs its Lighthouse clinical registry abstraction platform on Claude. His statement appeared in the Claude customer case study about Carta Healthcare.